The content-creation skill in Anthropic's marketing plugin lists six hook formulas, a hook being the opening line of a piece of content. They are a surprising statistic, a contrarian statement, a question, a scenario, a bold claim and a story opening. A sample sentence illustrates each one. For the question hook, the sample reads: "When was the last time a marketing email actually changed what you bought?"